**I want srt to block one exact filename with an asterisk in it, no pattern matching. And once I've done that, it hides the file on Linux even if it shows up mid-command, right?**

The first part is possible, but the second is mistaken for reads. In Anthropic Sandbox Runtime (srt), replace the string with an object marked as literal:

```json
{ "path": "/work/*.env", "literal": true }
```

An entry in this form names that path and nothing else. It is never a pattern, whether or not the path exists, so it can deny a file that is not there yet in a folder that is not there yet.

Linux has a limit, however. A `denyRead` for a path that does not exist when the command is wrapped hides nothing in that command, whether the entry is marked literal or not.